**New here. Do I have to set up an eval before I can do anything about latency in my Claude API app, and how would I get one?**

You can do a good deal without one. Profiling where the time goes, listing the options and proposing diffs need no eval. The eval becomes necessary when you want to confirm that a latency change kept quality, which is a condition for calling it a win. To create one for a project that lacks it, run:

```
/claude-api build-eval
```

`/claude-api latency-optimize` offers this subcommand once when it finds no eval, and on a yes it carries on in the same session. Until then, it lists first the options least likely to change answers and marks those that most need a quality check.